A helper function in a property-maintenance app strips empty values from request bodies before sending them. The developer tries to start the dispatcher assistant without its usual instructions for one conversation, yet the instructions still apply.

In Managed Agents on Claude Platform, `agent_with_overrides` adjusts an agent's configuration for one session, and a missing field differs from an empty one. Each field has three states:

- Omitted: the session inherits the value from the referenced agent version.
- `null`, or `[]` for list fields: the field is cleared for the session.
- A value: it replaces the agent's value in full.

The helper turned `system: null` into an omission, so it must let that value through. Clearing applies in full to `system` and `skills`. Three fields have exceptions that return 400: `model` is never clearable, `tools` cannot be cleared while effective `skills` is non-empty, and `mcp_servers` cannot while an `mcp_toolset` in effective `tools` references one.